# Planning note: prompt training for a development team

**Goal.** Our developers need shared methods for writing prompts for Claude and for testing them.

**Proposal.** Use two sections of "Building with the Claude API", a course hosted on Claude Academy (academy.claude.com): Prompt evaluation and Prompt engineering techniques.

**Position in the course.** These are the second and third sections, right after Accessing Claude with the API. The rest of the course consists of Tool use with Claude, RAG (Retrieval Augmented Generation) and Agentic Search, Features of Claude, Model Context Protocol, Anthropic apps (Claude Code and computer use), Agents and workflows, and a Final assessment.

**First session: Prompt evaluation.** Six lessons precede the section's quiz:

- Prompt evaluation
- A typical eval workflow
- Generating test datasets
- Running the eval
- Model based grading
- Code based grading

**Second session: Prompt engineering techniques.** Five lessons precede the section's quiz:

- Prompt engineering
- Being clear and direct
- Being specific
- Structure with XML tags
- Providing examples

**Order.** We keep the course's own sequence, with evaluation ahead of prompt engineering, so the team has seen test datasets and both grading methods before it studies the writing techniques.

**Scope.** The two sessions include two of the course's eight quizzes. Developers who continue through the remaining sections reach the Final Assessment, which is the last quiz, and the completion badge is listed after it.